**One migration step that copying fields will miss**

Turning a Messages API request into a Claude Managed Agents agent involves more than copying top-level fields across. The geography setting sits at the top level of a Messages request, but an agent holds it only inside `model`. A bare model string has no room for it, so `model` becomes an object during the migration:

```json
{"id": "claude-opus-5-6", "inference_geo": "global"}
```

The parameter that changes position is `inference_geo`, whose name is the same in both APIs.